An analyst preparing slides on the Claude Cookbooks latency cookbook needs the uncached starting point, a few sample tasks and the final comparison, and has to work out which log holds what.

The baseline run without caching is in `results/baseline.jsonl`, where `caching` is `"off"` and the fields match those of the main sweep log, `results/sweep.jsonl`. Three of that baseline's tasks appear in `results/examples.jsonl`, in the shape that `baseline_task()` returns.

The final run behind "Putting it all together" is in `results/race.jsonl`. It followed the same loop rules, but its seconds were timed by the authors' client and include the network, whereas the sweep log uses the service's timing plus a fixed network allowance. The analyst should label the two kinds of seconds separately. The extra fields in `results/race.jsonl` are described in `results/README.md`.